# Design Review: A Session-Based MCP Client and Server

**Under review:** a design in which a Model Context Protocol (MCP) server remembers information about each client between requests, and the client keeps a persistent connection open to it. The comments apply the arguments of SEP-2575, "Make MCP Stateless", created on 2025-06-18. That proposal is a Final, historical record, and binding requirements come from the current MCP specification and its changelog.

**Comment 1, server side.** Keeping session state for each client means writing logic to create it, manage it and eventually garbage-collect it. SEP-2575 named this logic as a common source of bugs and memory leaks.

**Comment 2, client side.** The persistent connection needs complex code of its own. The client has to cope with network failures, which the proposal called inevitable, and with reconnections. It also needs logic to resynchronize state after a disconnect.

**Comment 3, failure of an instance.** Under the stateful model that SEP-2575 criticized, session state is lost when the server instance handling the session fails. Recovery falls on the client, which must notice the broken connection, connect again (probably to a new instance chosen by the load balancer) and perform the entire initialization handshake a second time. The proposal described this as disruptive and inefficient, and as a cause of added complexity around "resumability".

**Requested change.** Apply the first and most preferred design principle of SEP-2575. Wherever it is possible, a request must be self-contained: it gives the server everything required to process it and does not depend on state from earlier requests. Please list what the server currently remembers per client, and mark which items could travel with each request.